# Marking the last cacheable block automatically in a Claude batch

A request in a Claude Message Batch can have its cache marker placed for it: the API finds the last cacheable block in the request and applies a cache_control marker there automatically. The setting belongs to the individual request, since it lives among that request's Messages API creation parameters. To turn it on, supply the optional `cache_control` parameter at the top level of `params`.